**Runner prerequisites for a non-GitHub repository**

The runner in a Claude Code self-hosted environment (public beta on Team and Enterprise plans) is the process in your network that clones the repository and runs the session. For a git host other than GitHub, it clones `https://<host>/<owner>/<name>`, so it needs credentials for that address that work without a prompt, plus network access to the host. If the environment's runners use the Anthropic git proxy, turn it off. The runner clones the branch you are on when you start the session from your checkout, so push that branch to the git host beforehand.